**My Skill's description is just "Spreadsheet analysis." Is that enough?** *First Agent Skill, and it seemed to sum things up neatly.*

It covers only half the job. The `description` field in the frontmatter of an Agent Skill's `SKILL.md` should answer two questions: what the Skill does, and when to use it. Your text hints at the first and says nothing about the second.

The "when" matters because Claude uses the description to choose the right Skill, potentially from 100+ available ones. A fuller version, written in third person, might read: "Analyzes spreadsheets and summarizes their contents. Use when the user shares a spreadsheet or asks about tabular data."

You have up to 1,024 characters, which leaves room for both parts. The field cannot be empty or contain XML tags.